**Q: I assume a dream in the Claude API can only be stopped before it starts running, and after that I have to let it finish. Correct?**

No. The beta Dreams API can stop a dream whose status is either `pending` or `running`, so a dream that is already under way can be stopped too. The request is:

```
POST /v1/dreams/{dream_id}/cancel
```

A dream here is the asynchronous job that uses past sessions to produce a reorganized version of a memory store. The cancel endpoint applies to those two statuses. The other three, `completed`, `failed`, and `canceled`, are final and don't change again. A dream's token usage counts can keep changing after a cancel.